Helen keeps the books part-time for a community garden and is not an accountant. The garden's fundraising letter has a sentence about taxes that someone copied from an older mailing, and no one can say who last checked it. She wants that kind of line caught before the letter reaches donors.

Claude Cowork does this in the Claude Academy tutorial "Plan a year-end campaign with Claude." In the tutorial's example, an operations lead is preparing a year-end appeal, and before it goes out Claude flags the tax wording for an accountant to confirm. The confirmation belongs to the accountant; Claude's part is to point at the wording ahead of sending. Helen can prepare the garden's appeal with Claude Cowork and take any tax wording that Claude flags to an accountant before the mailing date.